"How do we compare with our rivals in AI answers, and is it getting better?" A hotel group's analyst receives this question from her manager two days before a quarterly review. She needs several measures, not a single number, and she needs to show movement over time.

The AthenaHQ plugin for Claude has analytics capabilities that match the request. AthenaHQ is a platform for measuring and improving how brands appear across AI answer engines, and the plugin's analytics cover share of voice, mention rate, citation rate, average position, trends, prompts, sources, attributes and competitor benchmarks. Competitor benchmarks address the comparison with rivals, and trends address the change over time. One condition belongs in her report: for Claude-authenticated sessions, Claude-sourced answer text and the prompt, source and finding records derived from those answers are excluded from returned results, while other supported engines remain available.